**Getting an error code and description from the Zoom Cobrowse SDK**

An error code and an error description are both available to code that listens for failures in the Zoom Cobrowse SDK. They arrive on a single object supplied to an event callback, with the description in `error.message` and the code in `error.code`:

```javascript
cobrowse.on('error', (error) => {
  // error.code - Error code
  // error.message - Error description
});
```

As documented by the Zoom plugin's API reference in Anthropic's `knowledge-work-plugins` repository, the event to subscribe to is named `error`.